**Briefing: code as output and as check in Claude Agent SDK agents**

Anthropic's article "Building agents with the Claude Agent SDK," published September 29, 2025, gives code and formal checks several jobs in an agent, from producing deliverables to measuring quality.

*Producing files.* File creation in Claude.AI, a recent launch when the article appeared, was described as relying entirely on code generation. Excel spreadsheets, PowerPoint presentations and Word documents come from Python scripts that Claude writes; no model version is specified. Anthropic credited this method with consistent formatting and complex functionality that would be hard to get by other means.

*Checking code.* Linting is rated an excellent form of rules-based feedback, meaning feedback that states which defined rules an output broke and why. More in-depth feedback is better, Anthropic says, so the usual preference is to generate TypeScript and lint it instead of generating pure JavaScript, given the multiple additional layers of feedback that TypeScript provides.

*Catching recurring failures.* When an agent keeps failing at a task, Anthropic suggests asking whether a formal rule in the tool calls could identify and fix the failure. Other symptoms point elsewhere. An agent that misunderstands its task might lack key information, which calls for reconsidering how its search APIs are structured. An agent unable to repair its own errors may need more useful or creative tools.

*Measuring change.* Should performance shift as features are added, the advice is to run programmatic evaluations, or evals, on a representative test set drawn from how customers use the agent.